Automatic renewal of the server certificate, under the setup token or your own CA options of a Claude Enterprise MCP tunnel, runs every day and should be checked on each install of the stack. Once 30 days or less remain, it signs a new certificate with that install's certificate authority (CA). No token, API call or proxy restart is involved. It doesn't look at the CA's own expiry date, so read that on the tunnel's page.